**Q: I'm writing up a Claude cost comparison for my team and I'm not certain my per-run dollar amounts match real billing. Is the work still usable?**

Yes, if you lead with ratios. When you compare model × effort cells (one Claude model at one effort level each), a ratio between two cells costed on the same billing basis is more robust than either absolute figure. Absolute costs depend on the accounting: an eval harness may count prompt-cache reads and writes differently from how the Claude API bills them.

The condition matters. Dividing a harness-ledger cost by an API-billed cost mixes two bases, so note the basis next to each cell and compare only matching ones. Check the ledger's cache pricing before quoting dollars.